Keeping thinking valid across a model switch takes a look at each pair of models in the route. Where one Claude model reads the other's blocks and checks them against the preceding conversation, as Claude Opus 5.5 does with blocks from Claude Sonnet 5.5, both need an identical prompt and identical tool definitions. Any other model is free to have its own, held constant over its turns. On the Claude API, the request fields to align are the top-level `system` and `tools`.